A nonprofit has about thirty Slack channels with volunteer guests. Omar, an Owner of its Claude organization, wants Claude to answer in just one of them, `gala-planning`, and he is about to change the option on the workspace's page.

That would open far more than he intends. Claude Tag's **How should Claude work in channels with guests** setting applies to every guest channel the scope covers, and a workspace scope covers that workspace's channels. A channel without its own value shows **Inherit** and takes the value from its workspace, or from the **Slack** page.

Omar instead opens the `gala-planning` page under **Claude's access > Channels**, goes to the **Access** group on the **Advanced** tab, and replaces **Inherit** with **Channel only** or **Full access**. The other guest channels keep inheriting the default, **Restrict**, under which Claude doesn't reply.